**Returning a custom tool's output to a Managed Agents session**

After a client runs a custom tool for an agent in a Managed Agents session, it reports the outcome back and can flag a failure through the optional boolean `is_error`. The report points to the agent's call by putting the id of the `agent.custom_tool_use` event in `custom_tool_use_id`. That id may show up as well in `stop_reason.event_ids` on a `session.status_idle` event, though such an event can be long delayed or never sent. The Claude API's beta Managed Agents sessions call this report a `user.custom_tool_result` event.